Ingrid maintains a Claude Code plugin for a customer support engineering team. She wants each session to be titled automatically when an engineer submits a request, and she has a response style in her plugin that needs a header option previously unsupported there.

Claude Code 2.1.94 brought both additions. For titles, it added `hookSpecificOutput.sessionTitle` to `UserPromptSubmit` hooks, which are the hooks tied to the user submitting a prompt. Ingrid's hook supplies a value in that field to set the session title. For her response style, which Claude Code calls an output style, the release added support for the `keep-coding-instructions` frontmatter field in plugin output styles. Frontmatter is the block of fields at the top of a file, and Ingrid can include this field in her plugin's output style from 2.1.94 onward.